# Common misreadings of four Claude Code subagent fields

The frontmatter of a Claude Code subagent file has optional fields whose names invite wrong guesses. This definition uses four of them:

```yaml
---
name: dependency-updater
description: Updates dependencies and reports what changed
background: true
isolation: worktree
autoCompactWindow: 120000
memory: local
---
```

**"Without `background: true`, the subagent starts in the foreground."** It doesn't. A custom subagent that Claude spawns from the main conversation starts in the background by default. What `true` adds is that the subagent stays there even if Claude asks to wait for it.

**"The worktree copies my current commit."** Setting `isolation` to `worktree` gives the subagent a temporary git worktree, and its default starting point is the repository's default branch rather than the parent session's `HEAD`. The worktree may also not outlast the run, because Claude Code can remove one that the subagent left unchanged.

**"`autoCompactWindow` takes any number."** The field lowers the auto-compact window, measured in tokens, for this subagent, and the count must be `100000` or higher. The `120000` above qualifies. Claude Code v2.1.296 or later is required.

**"`memory` is a true-or-false switch."** Its value is a scope: `user`, `project` or `local`. Naming one gives the subagent persistent memory, which is what makes cross-session learning possible.

Spelling matters as well. Multi-word names such as `autoCompactWindow` are camelCase and must match exactly, since Claude Code ignores an unrecognized field without reporting an error.